Hannah supports an older in-house document tool whose server still asks the client's model to draft summaries. Nobody has budget to rewrite it, and she wants to know what happens once the protocol drops that ability. The server uses Sampling in the Model Context Protocol (MCP).

The answer depends on which protocol version the client and server negotiate. SEP-2577, created on 2026-04-14, described life after removal of Roots, Sampling and Logging, which may happen in specification versions released more than one year after the deprecating version. Implementations that negotiate an older version that includes the features still have access to them through that version's schema. Implementations that negotiate a version that has removed them no longer have access. Hannah's server can keep calling `sampling/createMessage` only on connections that settle on a version containing it.